A film-club recommendation bot displays a footer: "Knows movies through January 2026." The developer took that date from the training details of Claude Sonnet 4.6, the model behind the bot, but it is the wrong one to promise.

Claude Sonnet 4.6 has two dates. Its training data cutoff is January 2026. Its reliable knowledge cutoff, the date through which the model's knowledge is most extensive and reliable, is August 2025. The footer should cite August 2025, because the months after it fall outside that most dependable range.

If club members care about later releases, current models reach further. The reliable knowledge cutoff is June 2026 for Claude Fable 5.2 and Claude Haiku 5.5. For Claude Opus 5.6 and Claude Sonnet 5.6 it is October 2026, fourteen months beyond Claude Sonnet 4.6.